**Who receives risk detection alerts from a self-hosted Claude Managed Agents server? I assumed I could send some alerts to one team and some to another through the recipient list.**

The list doesn't divide alerts up. `mail.recipients` (`CMA_MAIL__RECIPIENTS`) holds the addresses that get every alert, so each email goes to all of them, and each recipient sees the others.

```yaml
mail:
  host: smtp.example.com
  from: cma-server@example.com
  recipients:
    - alerts@example.com
    - user@example.com
```

Write each entry as a plain address with no display name in front of it. The setting is required and has no default, so you must supply it together with `mail.host` and `mail.from` whenever you set any `mail` setting other than the password.